**From a zip on disk to a verdict and a plugin count**

Given `marketplace.zip` on your machine, a few lines of Python reveal whether its content is valid and how many plugins its `marketplace.json` declares, a count that drops to `0` if that file is unreadable. The Claude Enterprise Plugins API expects a `multipart/form-data` body whose sole part is a named file under `archive`, with no other form fields. Opening the file in binary mode and passing it to `validate_archive` sends that request:

```python
import anthropic

client = anthropic.Anthropic()

with open("marketplace.zip", "rb") as archive:
    report = client.organization.plugin_marketplaces.validate_archive(archive=archive)

print(f"valid: {report.valid}")
print(f"plugins declared: {report.total_plugin_count}")
```